Suppose a data analyst expects a drug might help women more than men and needs the protocol to say how that difference will be tested. Anthropic's clinical-trial-protocol skill for Claude Code specifies an interaction test: a regression model with a term that combines treatment and subgroup.

```
Outcome = Treatment + Subgroup + Treatment×Subgroup + [Covariates]
```

The p-value for the `Treatment×Subgroup` term indicates whether the treatment effect differs between the subgroups, here male and female participants. The skill considers P < 0.10 suggestive of an interaction. That level is more lenient than 0.05 because interaction tests have low power, meaning they can easily miss a real difference. When the interaction p-value is below 0.10, the difference is described along with a note that the finding is exploratory.